**Manual and `acceptEdits` modes: small artifact changes**

In Manual mode or `acceptEdits` mode, Claude Code asks before publishing a small change that Claude makes to an artifact's file when Claude can't edit that file without your approval. A project file in Manual mode is one example. The prompt appears even if an allow rule covers the `Artifact` tool, since it is the edit to the file that needs approval. An artifact is a live page that Claude Code publishes from a session to claude.ai.